**Shortening the wait after an organization move in Claude Code**

For as long as 30 days after developers move to a new organization, their computers may still accept the old organization's Enterprise Admin Console commands for Claude Code in the terminal. Two fixes end the wait, each effective at the next Claude Code start. An admin can add the new organization to `forceLoginOrgUUID` in the computer's managed settings, placing `"parentSettingsBehavior": "merge"` beside it where the computer also runs Claude Desktop on the provider. The other fix is to delete this file in the developer's user account:

```
~/.claude/state/hybrid-organization-lock.json
```